**Sprint plan: adding memory and teamwork to a recipe-testing agent on Claude Managed Agents**

Claude Managed Agents is Anthropic's fully managed harness, launched in beta, for running Claude as an autonomous agent. Our agent scales recipes and logs kitchen results. The four tickets below are ordered by how much access each one needs.

**Ticket 1: remember results between sessions.** Memory for Managed Agents entered beta on April 23, 2026 under the standard `managed-agents-2026-04-01` header. We already send that header, so work can begin now.

**Ticket 2: try multiagent orchestration and Outcomes.** Both reached beta on May 6, 2026, and both used the same standard header. No additional header goes into the client.

**Ticket 3: build a review screen.** The May 6, 2026 release added filtering and sorting options. Sessions could be filtered by status, and events could be filtered by type and by creation time. The screen narrows the session list by status first, then shows one event type for a chosen afternoon.

**Ticket 4: clean up the memory store (blocked).** After months of use, we expect repeated notes about oven temperatures and outdated notes about suppliers. Dreams address this. Released on May 6, 2026 as a research preview, a dream read an existing memory store alongside past session transcripts and produced a reorganized output memory store. In that output, duplicates were merged, stale entries were replaced, and new insights were surfaced. Dream endpoints were gated by their own beta header, `dreaming-2026-04-21`, and teams had to request access at https://claude.com/form/claude-managed-agents. The ticket stays blocked until that request is granted.